`bulkFiatEdit` is the GraphQL mutation that the tres-cost-basis skill, part of the TRES Finance plugin for Claude Code, uses to override an asset's fiat unit prices across a date range. It is useful for fixing MISSING_FIAT issues, where a sub-transaction has no fiat price, and for correcting OTC prices. One call can write fiat values to many sub-transactions, so the skill tells Claude to always confirm the parameters with the user before executing it.

```json
{
  "assetClassId": 42,
  "currency": "USD",
  "startDate": "2024-01-01",
  "endDate": "2024-01-31",
  "unitPrice": 1.0,
  "updateExistingFiat": false
}
```